A student writing his first agent has a folder called `study-helper` with a `skills` folder inside. Since skills are what he wants, he configures the location as `./study-helper/skills`, and his add-on is missing from the loaded list when the session starts.

For a plugin in the Claude Agent SDK, `path` should name the plugin root directory. The root is the parent of `skills/`, `agents/`, `hooks/`, `commands/`, or `.claude-plugin/`, so he pointed one level too deep. The corrected Python options are:

```python
from claude_agent_sdk import ClaudeAgentOptions

options = ClaudeAgentOptions(
    plugins=[{"type": "local", "path": "./study-helper"}]
)
```

A relative path like this one resolves against the `cwd` option. If the plugin is still absent from the `plugins` list in the init message (the system message with subtype `init`), that message's `plugin_errors` field gives the reason.